# Questions and answers: everyday plugin upkeep in Claude Code

**My plugin shows both Configure options and Configure. Is one a duplicate?**
No. In a plugin's details menu on the **Installed** tab of `/plugin`, they edit different things. **Configure options** opens the dialog for the `userConfig` options that the plugin's manifest declares and you can change. **Configure** belongs to a marketplace plugin's bundled MCP server and sets that server's own `user_config` settings. A single plugin can qualify for both.

**Why did `Plugins changed. Run /reload-plugins to activate.` appear in my session?**
You can see this message when Claude Code syncs a plugin that was added or removed on your claude.ai account into an interactive session. Running `/reload-plugins` in that session loads the change. If you skip it, the change waits until you next start Claude Code.

**The repository enables a plugin I don't want. Can I opt out without affecting teammates?**
Yes. When the repository's `.claude/settings.json` enables the plugin, choosing **Uninstall** on the **Installed** tab or running `/plugin uninstall` brings up two choices. **Disable for me** records `false` for the plugin in your `.claude/settings.local.json`, and the plugin remains installed for the project. The other choice, **Uninstall for everyone**, deletes it from the shared `.claude/settings.json`.

**How do I spot plugins I've stopped using?**
Check the **Not used recently** header on the **Installed** tab. Plugins listed under it go unused yet still add startup and context cost, so disable or uninstall the ones you don't need.